A developer named Yuki wants to recognize which of Claude's tool calls belong to her company's document system, so she needs to know what their names look like.

In the PaperOffice plugin listing in the Claude marketplace, every tool shown begins with the prefix po_, followed by a group name. Some examples:

```
po_aiocr_analyze
po_anonymization_anonymize
po_anonymization_pii_detect
po_anonymization_redaction_apply
po_compliance_activate_worm
po_analytics_due_dates_get
po_analytics_financial_overdue_get
po_bi_dashboard_get
```

The groups visible there are aiocr, analytics, anonymization, bi and compliance. Analytics is the largest group shown, with others such as po_analytics_overview_get and po_analytics_trends_get, and the bi group also includes po_bi_workspace_metrics_get. The names displayed are only part of the set, since PaperOffice says the plugin has more than 300 tools.